Aligning both mappings to `primaryEmail` is the fix for a Google Workspace SSO/SCIM email mismatch on Claude Enterprise plans and Console organizations using SCIM provisioning. In the Google Admin console, the admin does the following:

1. Maps the email attribute to `primaryEmail` under Apps → Web and mobile apps → [Claude app] → Auto-provisioning → Attribute mapping.
2. Sets Name ID to Basic Information → Primary email under SAML → Service provider details.
3. Maps the SAML email attribute to Basic Information → Primary email.
4. Saves all changes.

Existing records update only after a full re-sync.